**I assumed the Product Pricing for Etsy plugin only works with numbers I type in, and has no way to see my real listings. Is that right?**

No, that is mistaken. The Claude marketplace listing for Product Pricing for Etsy says that a seller can connect their Etsy shop and use the prices of their own listings. The same sentence of the listing names two checks a seller can run, one on free shipping and one on Offsite Ads, which is one of the fees Etsy can charge on an order. In the listing's words: "Check free shipping and Offsite Ads, or connect your shop and use the prices of your own listings."